An assistant for a browser-based diagram editor reads the page and finds almost nothing: the shapes on screen are drawn on a canvas and don't show up as elements it can name.

With the browser use tool on the Claude API (`browser_toolset_20260801`), coordinates are the fallback for content the accessibility tree doesn't describe. Canvas-rendered interfaces often have no useful node. The same goes for embedded video or remote-desktop surfaces, heavily virtualized lists, and elements inside cross-origin iframes.

Claude handles these by looking at `screenshot` and `zoom` images and clicking by coordinate, using a target with integer viewport pixels:

```json
{ "target": { "type": "coordinate", "x": 412, "y": 260 } }
```

The developer's executor, the code that runs each call in the browser, needs to implement `screenshot`, `zoom`, and coordinate clicks. It also resolves which frame a coordinate lands in, which matters when the editor embeds iframes.